A retry can reveal that an apparently failed request to the beta Claude Tag API (Claude Enterprise organizations only) was saved after all. Resending an added credential then yields `credential_already_exists`, and resending an added domain entry yields `domain_already_exists`. Channel setup is similarly uncertain, since the setup may have completed although the failure carries no error code. All of this follows from a property of the `503` status: it leaves open whether anything was stored.